A legal operations manager keeps finding cases where nobody recorded which law firm was hired, who approved the spend, or whether the paperwork was signed. The outside counsel step of the `/matter-intake` skill, in the litigation-legal plugin from anthropics/claude-for-legal, asks for these details when a matter opens:

- the firm
- the lead partner
- the lead partner's email, which the `/oc-status` skill uses to draft status requests
- the engagement letter status: `signed | pending | none`
- the budget authorization, meaning the amount and the approver

It also asks for the path to the engagement letter if it is signed. One check applies to gaps: the skill tells Claude to flag any matter rated medium risk or higher that has no outside counsel assigned.